Claude Opus 5.6 can take on the hardest conversations that a customer support agent on the Claude API is likely to meet. The most complex support scenarios are those that require deep reasoning across long conversations with many steps, and this model suits them. It is also the suggested starting model for support chat in general, since it balances cost, accuracy and response time.